After the `api.atlassian.com` connector is saved in a new Claude Tag bundle, no channel can use the scoped Atlassian token yet. The admin opens it up by naming a workspace or channel: **Add place** brings up the **Where** choice, **Add** confirms the selection, and **Save changes** stores the chosen places. The **Add place** button is found on the Atlassian gateway bundle's page under **Where it applies**.